**I'm setting up an MCP server with v2 of the TypeScript SDK and it will only talk over stdio. I believe I can skip Express entirely. Is that correct?**

Yes. The SDK v2 guide in the mcp-builder skill of Anthropic's anthropics/skills repository splits installation into three commands and marks the second one as Streamable HTTP only:

```bash
npm install @modelcontextprotocol/server zod
npm install @modelcontextprotocol/express @modelcontextprotocol/node express   # Streamable HTTP only
npm install -D @modelcontextprotocol/client typescript tsx @types/node @types/express
```

The first command installs the server package and `zod`, which a v2 server uses for its schemas. The second adds `express` and two adapter packages, and a server needs them only when it serves Streamable HTTP. The third installs the dev dependencies. A stdio-only server can also leave `@types/express` out of that last command.